A travel blogger who writes a little code bookmarked an Anthropic example months ago, one that plans a driving holiday with agents. When she opens the bookmark, she finds a short notice where the code used to be.

She is looking for the road trip planner example for Claude Managed Agents, Anthropic's hosted runtime for stateful, tool-using agents. It used to sit in the anthropics/claude-cookbooks repository under `managed_agents/roadtrip_planner`. It now lives in the Claude Quickstarts repository, anthropics/claude-quickstarts, at `managed-agents/roadtrip-planner`:

```
https://github.com/anthropics/claude-quickstarts/tree/main/managed-agents/roadtrip-planner
```

The example moved because it is a runnable app, and runnable apps belong in claude-quickstarts. She should update her bookmark to the new address and note that both folder names in the new path use hyphens where the old ones had underscores.